**A policy folder that can't be listed**

Kwame, a DevOps engineer, splits his company's Claude Code policy into several small files in one folder. After a change to a workstation, Claude Code reports a line he hasn't seen before:

```text
Managed settings drop-in directory could not be read:
```

The underlying error follows the colon. The folder is `managed-settings.d/`, which holds drop-in files of managed settings, the policy an organization deploys. Claude Code reports this message when the directory exists but can't be listed.

It appears instead of the parse error, `Managed settings document could not be parsed as a JSON object`, which names a specific source, such as one drop-in file's path. The two messages send Kwame to different places. The parse error calls for fixing or removing the named document, whereas this one concerns listing the directory, so he starts from the underlying error.